A quick overview of which agents are in which state in a Claude Managed Agents (beta) session needs two values per thread: a label and a status. In Python, advisor threads can be labeled by `agent.type` and the others by `agent.name`, while the status comes from `thread.status`. The threads themselves come from `client.beta.sessions.threads.list`, called with the session's ID:

```python
for thread in client.beta.sessions.threads.list(session.id):
    agent = thread.agent
    label = agent.type if agent.type == "advisor" else agent.name
    print(label, thread.status)
```